`maxEffortLevel` is a Claude Code setting added in version 2.1.267. It sets a cap on the effort level, and the cap applies on every provider, Bedrock, Vertex and Foundry included. The setting can be placed at the top level or given per model under `modelSettings`. It works as a ceiling only: users remain free to pick an effort level lower than the cap.